How many of yesterday's bulk-written safety tips were turned down? A beekeeping-supply shop's developer wants that number before publishing, and has so far been skimming the output by eye.

The tips came from a Claude Message Batch, an asynchronous run of many Messages API requests. In the Python SDK, two conditions on each entry's `result` identify a request that a safety classifier declined. First, `result.type` equals `"succeeded"`, because a declined request is reported under that type. Second, `result.message.stop_reason` equals `"refusal"`, which tells it apart from an ordinary answer.

```python
client = anthropic.Anthropic()
batch_id = os.environ["MESSAGE_BATCH_ID"]

refused_ids = []
for entry in client.messages.batches.results(batch_id):
    result = entry.result
    if result.type == "succeeded" and result.message.stop_reason == "refusal":
        refused_ids.append(entry.custom_id)

print(len(refused_ids))
```

`MESSAGE_BATCH_ID` must hold the ID of a batch that has ended. The collected `custom_id` values show which tips still need a retry on another model.